**One org always 404s on the Security posture endpoint, another got rate limited. Do I log those as changes?**

No. In the Compliance API, an organization that the Security posture endpoint doesn't serve returns a 404 on every run of your daily check of stored events against current results. Treat it as "not read on this run." Apply the same label to an organization whose calls still fail after your retries, for instance on 429 responses; pace your calls to handle those. A failed call never counts as a change.

For organizations that do answer, keep a list of those returning a 200 and save the `evaluated_at` from each one's first 200. That value marks your first run for the organization.